# Where Claude artifacts are edited

Claude on the web and Claude Desktop are the two places to edit a Claude artifact. An artifact, such as a doc from Claude Docs, a deck from Claude Slides, or a design from Claude Design, opens in a panel beside the conversation. Making changes to it calls for either the web version of Claude or the Claude Desktop app.